Suppose someone plans to close their Claude account but still wants a copy of their data. They should export their Claude data first, using web or desktop, and only then delete the account. The order can't be flipped, since a deleted Claude account is unrecoverable and takes away access to the user's conversations, projects and other saved data.